An orthopedic device team cannot settle on a single main outcome: the surgeon cares about pain and the engineer cares about function. They also want to test one additional outcome formally. Their regulatory affairs lead asks what the protocol must say in that case.

The clinical-trial-protocol skill in Anthropic's anthropics/healthcare repository addresses both points under Statistical Hypotheses (Section 9.1). If a protocol has multiple primary endpoints, it states hypotheses for each one and specifies a multiplicity adjustment, the statistical correction for testing more than one hypothesis. If formal testing is planned for key secondary endpoints, the protocol states their hypotheses too and specifies whether that testing is conditional on the primary endpoint reaching significance. For this team, that means separate hypotheses for pain and function, a named adjustment, and an explicit statement on whether the extra outcome's test depends on the primary result.